An Enterprise plan admin might expect network-level access controls to govern what people send Claude in Slack, but for Claude Tag they don't. A message sent to Claude in Slack falls outside two such controls of the Claude organization: the IP allowlist and tenant restrictions. By default anyone in a connected workspace can still invoke Claude in channels, and narrowing that group is done by an Owner on the **Advanced** tab of the **Slack** page.